Message threads, a beta feature of the Claude Messages API, are not eligible for zero data retention (ZDR). A thread's contents are the conversation, the system prompt and the tools. They sit in memory, encrypted under a server-managed key, and are never written to durable storage. Deletion happens no more than 1 hour after the thread was last used. Using threads has no effect on your use of other features that are ZDR eligible.